"Read and Send iMessages" is an extension of Claude for Desktop on a Mac that gives Claude two abilities: reading messages and sending replies. After helping choose a potluck dish, for example, Claude can message the host. A user might write: "Please send Sarah a message back saying I'll bring brownies for 15 people. Let her know I can make a small gluten-free batch too."